**Time and session access behind `/diff`**

Timing in Claude Code's `/diff` pane comes from three functions in the `clock` group of `$`: `clock.now`, `clock.every` and `clock.after`. Four more, from the `session` group, concern the session itself: `session.root`, `session.messages`, `session.id` and `session.cwd`. These seven calls are made by the `diff` mod, a plugin built into Claude Code whose hooks receive `$` when the engine's events fire.